The **Access** picker on the **Microsoft 365** card of the Claude for Government Config page gates write actions in the Claude Desktop Microsoft 365 connector. Claude Desktop offers a write action, such as sending mail with `Mail.Send`, only when that action's permission is selected in the picker. The permission must also be added and approved on the Microsoft Entra app registration. To give groups different write permissions, an administrator sets the card at the group scope on the Config page.